**Q: With matter workspaces turned on, I take it the redraft skill stays out of other matters' files unless I allow it?**

That's right. The policy-redraft skill in the regulatory-legal plugin of Anthropic's anthropics/claude-for-legal repository states: "Never read another matter's files unless `Cross-matter context` is `on`." When matter workspaces are enabled, each matter has its own folder under `~/.claude/plugins/config/claude-for-legal/regulatory-legal/matters/<matter-slug>/`, and the skill tells Claude to load the active matter's `matter.md` and write its outputs to that folder. Reading files that belong to a different matter is permitted only when the `Cross-matter context` setting is `on`.